Getting more work through under a Claude API rate limit is one reason to keep prompt prefixes cached longer, since a cache hit is not deducted against that limit. Another reason is a latency-sensitive product whose follow-up prompts might be sent after the default 5 minutes have elapsed. Either goal points to the same option in Claude prompt caching, the 1-hour cache duration, which is priced at additional cost and enabled like this:

```json
"cache_control": {"type": "ephemeral", "ttl": "1h"}
```